Rosa and her brother both code with an AI assistant in the terminal, and over dinner they argue about which contract they actually agreed to. She pays for a personal Max subscription to work on a hobby game. He uses a seat on his employer's Team plan.

Both are running Claude Code, but different terms apply to each. Claude Code use falls under Anthropic's Consumer Terms of Service for people on the Free, Pro, Max, and Ultra plans, so that document governs Rosa. Team, Enterprise, and Claude API users fall under the Commercial Terms of Service, which is what applies to her brother.

Rosa can read hers at https://www.anthropic.com/legal/consumer-terms, and her brother's are at https://www.anthropic.com/legal/commercial-terms. A developer who runs Claude Code as a Claude API user would be in the commercial group along with him.